A restaurant booking assistant built on Claude Haiku 5.5 was recently sped up by making it answer with no reasoning first. Since then, it sometimes tells a diner about free tables without checking availability. At other times, something shaped like a function call appears in the chat window and never runs.

Both symptoms are known costs of turning off thinking, here done with `thinking={"type": "disabled"}` in a Python Messages API call. On models that allow thinking off, including Claude Haiku 5.5, Claude can then skip a tool call that it needs, or write the call out as plain text.

Thinking off suits short, routine tasks and lowers quality on tasks with several steps. For faster or cheaper replies, remove the `disabled` setting and lower effort, which leaves Claude able to think about the rare hard request.